Precedence among restrictions in the Claude Tag API (beta, Claude Enterprise organizations only) decides the response when several restrictions on Bundle changes describe one organization. The first match in this sequence wins:

1. A restricted compliance configuration, such as zero data retention
2. Use of a customer-managed encryption key (CMEK)
3. Approval for CMEK, or a setup in which Anthropic cannot rule out such a key
4. Data stored outside the US
5. Not being enabled to run Claude's sessions in the cloud